"Suitable patients with adequate kidney function" is all a cardiologist has written so far about who may join his trial, and the nurses who will enroll people cannot tell what to check.

The eligibility guidelines in the NIH/FDA protocol template, bundled with the clinical-trial-protocol skill in Anthropic's anthropics/healthcare repository, cover Sections 5.1 Inclusion Criteria and 5.2 Exclusion Criteria and ask for more precision. The criteria should define the participant characteristics required for study entry or enrollment. They should identify the specific laboratory tests or clinical characteristics that will be used for enrollment or exclusion. They should also be developed with the risks of the study intervention in mind, so that those risks are minimized. The cardiologist replaces his phrase with named tests and ranges, then reviews each known risk of the drug against both lists.